"Putting it all together" and "Conclusion and badge" are the two parts that close the lessons of "AI Fluency for pK–12 Educators" on Claude Academy. The first contains the lesson "Tying it all together". The second contains the lesson "Closure and enrichment". Both come after the "Using AI responsibly" part, and "Putting it all together" is listed ahead of "Conclusion and badge" in the outline of this 10-lesson course.